**Error codes in `path couldn't be checked`**

Claude Code's `path couldn't be checked` plugin error includes the code the operating system returned, and that code suggests the fix. Causes include:

- `ELOOP`: a symlink in the path points at itself or forms a loop. Replace a self-pointing link with a real folder, or delete it.
- `EIO` or `ESTALE`: the path sits on a broken or stale network mount. Remount the share.
- `EACCES`: a directory above the path denies you permission to traverse it. Restore your execute permission on those directories.